Writing a short Python script needs no web access, so an agent built for that job in Claude Managed Agents (beta) should leave web search and web fetch off. The general rule is to give an agent just the tools its work calls for. The prebuilt toolset, `agent_toolset_20260401`, allows tools to be disabled one by one, as in this Python SDK argument to `client.beta.agents.create`:

```python
tools=[{
    "type": "agent_toolset_20260401",
    "configs": [
        {"name": "web_search", "enabled": False},
        {"name": "web_fetch", "enabled": False},
    ],
}]
```

The field that carries these per-tool switches is `configs`.